The dcf-model skill in Anthropic's financial-services repository adjusts its discounted cash flow (DCF) approach for high-growth technology companies. It recommends a longer projection period of 7-10 years and higher initial growth rates of 20-30%, with significant margin expansion over time. The weighted average cost of capital (WACC), the rate used to discount the cash flows, should be higher, at 12-15%. The skill also recommends modeling unit economics such as users and ARPU (average revenue per user).